**One tool for each gap in Claude's reminder handling**

Knowing when "now" is, adding a period to a date accurately, and creating a future notification are three jobs Claude cannot dependably do without help. Each one gets its own developer-built custom tool: one fetches the current date and time, one adds a duration to a date and time, and one sets the reminder. Used together, these three tools make up the reminder project in the Claude Academy course "Claude with Google Cloud's Vertex AI".